Helping a user review what a draft skill produced on its test prompts takes a data file and a script: Claude creates benchmark.json and runs `eval-viewer/generate_review.py`. Alongside that review, Claude runs quantitative evals. Together these actions make up the step where outputs are evaluated jointly by Claude and the user, in the core loop of skill-creator, Anthropic's skill-building skill in the claude-plugins-official repository on GitHub.